`response.unknown_prop` illustrates how the Anthropic Python SDK exposes undocumented response properties: they become extra fields on the response object, and you read one by its attribute name. Here `unknown_prop` stands in for whatever the property is really called. Responses in this SDK are Pydantic models, and `model_extra` on such a model holds all of the extra fields together as a dict.

```python
from anthropic import Anthropic

client = Anthropic()

response = client.messages.create(
    model="claude-opus-5-6",
    max_tokens=1024,
    messages=[{"role": "user", "content": "Hello"}],
)

print(response.unknown_prop)  # a single extra field
print(response.model_extra)  # every extra field, as a dict
```